**What's the "update all" command for Claude Code plugins? I've got a dozen installed.**

None exists: Claude Code has no command that updates every plugin in one go. The closest option works one marketplace at a time, a marketplace being the catalog you installed plugins from. In a session, run `/plugin`, open the **Marketplaces** tab, select a marketplace, and choose **Update marketplace**. Claude Code then refreshes that marketplace's listing, updates the plugins you installed from it, and reports any plugin it left for you to handle. Update those leftovers from their view on the **Installed** tab or with `claude plugin update <plugin>@<marketplace>` in your shell. If your dozen plugins come from several marketplaces, repeat the step for each.